**Q: I edited my build plan in the riv2025-long-horizon-coding-agent-demo repo and merged it to `main`. The running agent picks that up on its own, right?**

No. In Anthropic's archived riv2025-long-horizon-coding-agent-demo, built for AWS re:Invent 2025 and no longer maintained, the prompts live inside the Docker image that the agent runs from. The Dockerfile copies them in when the image is built:

```dockerfile
COPY prompts/ ./prompts/
```

That line places them at `/app/prompts/` in the image. Merging to `main` alone therefore does not update the running agent. After any change under `prompts/`, such as a `BUILD_PLAN.md` or a system prompt, you have to rebuild the image and push it before the agent sees the new text.